To offer Remote Control in a Claude Enterprise organization that has the unified HIPAA configuration applied, an Owner must enable another Claude Code feature first, since Remote Control depends on cloud sessions being on. Once the post-apply wait of at least 1 hour is over, the Owner opens **Organization settings > Claude Code** (https://claude.ai/admin-settings/claude-code), switches on **Cloud sessions**, and then switches on **Remote Control**. An organization that doesn't want Remote Control can leave that second toggle off.